**By the numbers: four figures that explain tool search**

The tool search tool, available on Claude 4.5 and later models, lets Claude load tool definitions on demand instead of holding the whole catalog in its context window. Four figures describe when it helps and how it behaves.

**30–50 tools.** Beyond this many available tools, Claude becomes less reliable at picking the right one. A library past that range is a candidate for tool search, which keeps selection accurate even across thousands of tools because only a focused set of relevant tools gets loaded.

**About 55k tokens.** A typical multiserver setup with GitHub, Slack, Sentry, Grafana and Splunk can spend this much context on definitions alone, before Claude has done any work.

**Over 85 percent.** This is the typical reduction that tool search brings to that overhead. The saving comes from loading just the 3–5 tools that a given request needs. The figure is typical rather than guaranteed.

**5 matches.** A single search returns up to 5 tools by default. The default can be overridden: Claude may set a `limit` in its search input.

The last figure fits into a short sequence. When `claude-sonnet-5-5`, for example, lacks a tool for the job at hand, it issues a search. The Claude API runs the search and responds with `tool_reference` blocks, each standing for a matching tool. The API then expands the references into full definitions on its own, and the model chooses from what was discovered and makes its calls.